The Cost API endpoint `/v1/organizations/cost_report`, in the legacy Usage and Cost API for Claude Console organizations, takes a date range and groupings as query parameters. This cURL request covers January 1 to January 31, 2025 and groups costs by both workspace and description. It sends the `anthropic-version` header and an Admin API key in `x-api-key`.

```bash
curl "https://api.anthropic.com/v1/organizations/cost_report?starting_at=2025-01-01T00:00:00Z&ending_at=2025-01-31T00:00:00Z&group_by[]=workspace_id&group_by[]=description" \
  -H "anthropic-version: 2026-10-21" \
  -H "x-api-key: $ANTHROPIC_ADMIN_KEY"
```